`external_user_details.onboarded_at` on a Claude API user profile is the time at which the entity opened its account with the platform, written in RFC 3339 format. For a profile whose `access_type` is `application`, that is when the end-user signed up. For a `passthrough` profile, it is when the company became the platform's customer. The value must be a complete timestamp and may be no more than 1 minute in the future.

```json
{ "external_user_details": { "onboarded_at": "2025-01-15T09:30:00Z" } }
```